**Persistent tool workflow (SEP-2322): the six steps**

The persistent tool workflow in Model Context Protocol proposal SEP-2322 (Multi Round-Trip Requests, created 2026-02-03) defines how a Task collects extra input:

1. The server sets the task status to `input_required` and can pause processing.
2. The client calls `tasks/get` and sees that more information is needed.
3. The client calls `tasks/result`.
4. The server returns the `InputRequests` object.
5. The client calls `tasks/input_response` with an `InputResponses` object and the `Task` metadata field.
6. The server resumes and sets the status back to `working`.

SEP-2322 is Final and kept as history, and the current MCP specification overrides it.